**Batch API rates and standard rates in a cost comparison**

Batch API rates are half the standard price on input and output tokens for the same Claude models, with requests processed asynchronously. They should not be mixed with standard rates inside one model comparison. When you compare Claude models by cost, either work out every model's cost at batch rates or work out every model's cost at standard rates.